Timeouts, non-200 statuses such as HTTP `413`, and invalid verdict bodies from an AI security server add up in Inference hooks, the Claude Enterprise feature that asks that server to allow or deny requests. It makes no difference whether the failing check concerned a prompt, a tool call or a file (file checks are beta), as all three are tallied together. When such server-attributable failures are sustained, they trip the circuit breaker and enforcement stops. Shadow mode is the exception, since errors there are never counted toward it.